**How to step through and inspect a tool runner in the Anthropic Ruby SDK**

The tool runner is a beta helper that executes Claude's tool calls and continues the conversation. These steps show what it sends and let you adjust the next request. `tool` is an instance of an `Anthropic::BaseTool` subclass.

**1. Create the runner.**

```ruby
runner = client.beta.messages.tool_runner(
  model: "claude-sonnet-5-6",
  max_tokens: 1024,
  messages: [{role: "user", content: "What's 15 * 7?"}],
  tools: [tool]
)
```

**2. Advance one message at a time.** `#next_message` gives fine-grained, manual control. Call it in a loop and stop when it returns `nil`.

```ruby
loop do
  message = runner.next_message
  break if message.nil?
  puts runner.params
  runner.params.update(max_tokens: 9999)
end
```

**3. Read and adjust the parameters.** In that loop, `puts runner.params` prints the request parameters behind the current response. The `update` call customizes the next request, here by raising `max_tokens` to 9999.

**4. Find the transcript in the right place.** The conversation up to now, tool calls and tool results included, lives in `runner.params[:messages]`. An array you passed as `messages` at creation, or assigned by way of `runner.params = …`, is copied by the runner, so it will not reflect later turns.

**5. Switch to streaming for live output.** To watch text and tool calls in real time, replace the loop with `#each_streaming`. It yields a stream whose events you iterate, and `accumulated_text` returns the concatenated text once the stream is read.

```ruby
runner.each_streaming do |stream|
  stream.each { |event| print(event.text) if event.respond_to?(:text) }
  puts "\nFinal: #{stream.accumulated_text}"
end
```